**Q: I saw `prophecy_databox` in Prophecy DataGPT and assumed that's the only databox tool. Is it?**

No. Prophecy DataGPT, Prophecy's plugin in the Claude marketplace, lists a set of ten databox tools. `prophecy_databox` is one of them, and the other nine add a suffix to that name:

```
prophecy_databox
prophecy_databox_copy
prophecy_databox_create_folder
prophecy_databox_delete
prophecy_databox_download_file
prophecy_databox_list
prophecy_databox_move
prophecy_databox_preview_file
prophecy_databox_search
prophecy_databox_upload_file
```

Three of those names end in `_file` (download, preview and upload), and one refers to creating a folder. They appear in the plugin's tool list next to others such as `prophecy_ai` and `prophecy_analyze_excel`.